The Trustfull connector, listed on the Claude marketplace, brings Trustfull's fraud intelligence and risk assessments into Claude. Trustfull is a platform for detecting and investigating fraud with signals from phone numbers, email addresses and IP addresses. Through the connector, users can retrieve risk signals and reason codes, investigate multiple identifiers together, and ask Claude to analyze and explain the findings.